**We're taking a Claude application to production. In short, what does each architecture buy us?**

Workflows buy predictability and reliability, which is what most production applications need. A workflow is a predefined series of calls to Claude, so you know the steps before it runs.

Agents buy flexibility. An agent gives Claude a set of basic tools and expects it to plan how to complete the task, which suits scenarios where the exact solution path can't be predetermined. A feature that always converts an incoming form into a standard summary has a known path and fits a workflow. A feature that handles open-ended requests whose steps depend on what the user asks is a candidate for an agent.